**My understanding is that Claude never handles my Customer.io password when I use the connector. Is that correct?**

That's correct. The Customer.io connector's listing in the Claude marketplace states that your Customer.io password never passes through Claude. You sign in with OAuth instead. While connecting, you choose which accounts and workspaces to include and which permission scopes to grant. The connector offers read, write, and delete access to Customer.io accounts and workspaces, and the moment you connect is when you make those choices about accounts, workspaces, and scopes.